A product manager has AI-written summaries live on item pages and is deciding where to show them next. The homepage team and the search team are both asking.

Scribd, Inc.'s rollout, as it stood at the time of Anthropic's case study, covered the same surfaces. The company first added Claude-generated descriptions to document pages, where Scribd's Steve Neola reported a 7% increase in viewers who ultimately signed up and subscribed. It was then expanding this enhanced metadata across its user-generated platforms. When it incorporated the descriptions into recommendations on its homepage, it saw similar improvements. Search was still ahead: Scribd, Inc. was preparing to integrate the descriptions into search results, so the case study gives no outcome for that step. The homepage result is described only as similar, with no separate figure.